A junior associate starts setup from inside a project folder, but the exemplar briefs she plans to share are in Downloads and Dropbox. Will the assistant be able to open them?

Possibly not, and the litigation-legal plugin in Anthropic's claude-for-legal repository checks for this. Before the orientation, its `/cold-start-interview` skill runs an install scope check. If the working directory is inside a project rather than the user's home directory, the skill tells Claude to warn once that the plugin may be project-scoped, meaning it can read only files in that directory.

The associate is asked to confirm one of two options before setup proceeds. She can continue with project scope and move the files into the folder. Or she can pause and reinstall user-scoped, following QUICKSTART.md, so documents in places like Downloads, Documents or Dropbox are readable. In the home directory, the check is skipped silently.